# Case study: a PuTTY user moves to the OpenSSH client in Claude Desktop on Windows

A developer opens SSH remote sessions from Claude Desktop on a Windows laptop. Her administrator has set `sshTransport` to `system-openssh`, so every host now connects through `ssh`. Her key is a PuTTY `.ppk` file with a passphrase, and only her `~/.ssh/config` refers to it.

`ssh` can't read the `.ppk` format. Claude Desktop 18.35363.0 or later works around this by giving `ssh` an OpenSSH-format copy, but only when the `.ppk` file is the connection's identity file in the app and doesn't keep the host on the built-in SSH client. A file named solely in `~/.ssh/config` isn't converted. She exports the key in OpenSSH format and selects the exported file as the connection's identity file.

Her teammates would need the same export in two other situations. One is a laptop with a Claude Desktop version before 18.35363.0. The other is a key with no passphrase whose file is on a network share, on a drive other than the one holding the application-data directory, or encrypted by Windows.

With the key sorted out, she notices a difference in prompts. The OpenSSH client signs in several times for one connection, and Claude Desktop reuses her typed passphrase for the other sign-ins of that connection. A typed password is handled the same way. A second host that she uses requires a push approval, and it asks at each sign-in. One-time codes and security key touches repeat in the same manner.